**Q: One line in a channel's combined Claude Tag instructions is out of date. How do I find which level wrote it?**

Check the levels one by one. The instruction source list in `sources` tells you which levels contribute and whose text comes first, but it doesn't mark where one level's text stops and the next begins.

Use the list as a checklist. For each channel or workspace in it, read the stored values (`include_inherited` left at its default of `false`), which return that level's own text alone. If the list includes `slack_default`, your organization's Slack defaults, look at that text in claude.ai. The Claude Tag API, currently in beta, is for Claude Enterprise organizations only.